**Q: A client connects to my MCP server on version `2026-06-30` but declares only the older `tasks.*` capability. Should I assume it understands the Tasks extension? And what about tasks it created the old way?**

Don't assume that. Under SEP-2663 (created 2026-04-27), the legacy capability is not part of the Model Context Protocol Tasks extension. On protocol version `2026-06-30`, servers MUST treat a client that declares only `tasks.*` as non-declaring with respect to the extension, whose identifier is `io.modelcontextprotocol/tasks`.

Legacy tasks get an allowance. If your server also supports the `2025-11-25` Tasks specification alongside the extension, it SHOULD continue to permit `tasks/get` and `tasks/cancel` requests from such clients on tasks created under that legacy flow.